Marcus hangs up after a ten-minute call with a criminal defense clinic client who mentioned, near the end, that a response is due Friday. He is writing up the call between classes and does not want the date to sit unnoticed in a paragraph of notes.

He logs the call with `/client-comms-log`, the communications log skill in the legal-clinic plugin of Anthropic's claude-for-legal GitHub repository. When a communication establishes a deadline, the skill tells Claude to offer `/deadlines --add`, so the date can be entered with the plugin's deadlines skill as well as in the log. The skill's own example is "client said they need to respond by Friday." The workflow writes the full command this way:

```
/legal-clinic:deadlines --add
```

The skill frames this step as an offer, so Marcus decides whether the deadline is added.